A new hire copied the team's setup commands into one terminal, opened Claude Code in another, and can't tell whether it is really talking to the company's Google Cloud project.

The `/status` command answers that. After starting Claude Code and running it, a working setup for Google Cloud's Agent Platform (formerly Vertex AI) shows `Google Vertex AI` on the `API provider` line. The `GCP project`, `Default region` and `Model` lines give the project ID, the region and the resolved model.

If no provider line appears, the environment variables aren't reaching the process. One fix is to export them in the same shell that launches `claude`. The other is to place them in the `env` block of the settings file, for example `~/.claude/settings.json`:

```json
{
  "env": {
    "CLAUDE_CODE_USE_VERTEX": "1",
    "CLOUD_ML_REGION": "global",
    "ANTHROPIC_VERTEX_PROJECT_ID": "your-project-id"
  }
}
```